**Q: I'm reading through the Claude Managed Agents notebooks and want to look at the sample CSVs and test files myself. Where are they kept, and is there a guide to the layout?**

All fixture data for these cookbooks, which are in the `managed_agents` directory of anthropics/claude-cookbooks, lives under `example_data/`. It comes in two kinds. The applied cookbooks draw their input CSVs and supporting assets from there. The guided tutorials read their planted-trap fixtures from the same place; `CMA_explore_unfamiliar_codebase.ipynb`, for example, is built with a planted stale-doc trap. For a map of the directory, open `example_data/OVERVIEW.md`.